**Twelve kinds of objects Claude can list**

Agents, app users, certificate authorities, domains, endpoints, event destinations, event subscriptions, IP policies, IP policy rules, Kubernetes operators, secrets and TCP addresses each have a listing tool in one Claude marketplace plugin. The matching tool names are:

```
gw_list_agents                    gw_list_event_subscriptions
gw_list_app_users                 gw_list_ip_policies
gw_list_certificate_authorities   gw_list_ip_policy_rules
gw_list_domains                   gw_list_kubernetes_operators
gw_list_endpoints                 gw_list_secrets
gw_list_event_destinations        gw_list_tcp_addresses
```

The plugin that provides all twelve is ngrok.